Long case files and questions that demand exactly the right information put pressure on an LLM search system. The usual method for such search is retrieval-augmented generation (RAG), but a basic version might not be enough when documents are large or when retrieval has to be precise. A developer using Claude who faces either situation can turn to a more advanced RAG variant: summary indexed documents, where Claude ranks per-document summaries against the query.